**Looking up a member by address**

When a developer knows a person's email address and wants that person's user ID or role in the organization, paging through every member is unnecessary. The Claude API can filter the member list by address. The value has to be formatted as an email, such as `user@example.com`, and it is passed in the optional `email` query parameter of the beta List Users endpoint, `GET /v1/organizations/users`.